Ravi is a postdoc who uses Claude for his own reading and analysis. He heard at a seminar that Claude can pull potency numbers and drug mechanisms from a curated European database, but he has not set anything up for it.

The piece he is missing is the ChEMBL connector, which links Claude to EMBL-EBI's ChEMBL database of bioactive molecules, biological targets, and activity measurements. An individual Claude user connects it in three steps:

1. Navigate to Settings > Connectors.
2. Find "ChEMBL".
3. Click "Connect".

This differs from the route for organization owners on Team and Enterprise plans, who use Admin settings > Connectors to add ChEMBL for their team. Once connected, Ravi can try a prompt such as "What are the ADMET properties for aspirin?"